Seeing a colleague's manager in people-search results from Claude Desktop's local Microsoft 365 connector takes two optional scopes. One enables the search itself, which matches a name to a user ahead of starting a Teams chat and returns phone numbers, department, office, and company. That scope is `People.Read`. The manager comes from `User.Read.All`, which needs consent from a tenant administrator, works only on Claude Desktop 19.9903.0 or later, and does nothing when `People.Read` is absent.